**External Storage in the Anthropic Go SDK**

External Storage was added to the Admin API beta in version 2.14.0 of the Anthropic Go SDK (anthropic-sdk-go), released on 2026-11-23. It arrived as part of the beta, not the generally available Admin API. Alongside it, the release added webhook events for two situations: external storage failure and external storage recovery.